An eval audit report is the write-up handed to the author of an eval, an eval being a set of test cases, a runner and a grader used to compare models, prompts or configurations in a Claude application. The report points at things worth a second look and does not grade the author's work. This restraint has a practical basis: the person who built the eval almost always knows something the auditor does not, such as a constraint, a deadline or a deliberate trade-off, and that knowledge can justify a choice that looks odd from outside.